To get a proposal deck with the right content at the right length, a user tells Claude four things up front: who the client is, which documents to draw from, which slides to build and approximately how many slides to produce. A typical slide list covers executive summary, client challenges, solution, implementation approach, pricing, case study, timeline and next steps. Together these details make up a good sales proposal prompt for Claude.